An exception on one data handling question does not carry over to the other. Running self-hosted under Legacy ZDR takes a deployment out of the general ineligibility for zero data retention (ZDR), yet the HIPAA ineligibility has no matching carve-out and reaches every sub-feature. The product with this uneven pair of statuses is Claude Managed Agents, which is in beta on Claude Platform.